Rather than rewrite a commuter rail assistant that stamps the current time into its system prompt every turn, a developer proposes letting the Claude API discard the resulting invalid thinking from `claude-sonnet-5-6`. The setting is `prefix_mismatch_behavior: "drop_block"`, sent with the beta header `anthropic-beta: thinking-binding-controls-2026-08-01`.

It ends the 400 errors but carries two costs. Claude can spend more output tokens working out reasoning it can no longer read. The prompt cache is also invalidated from the first dropped block onward.

A per-turn timestamp is the bad case. Preserved thinking binds each block to the content before it, so when that content changes on every turn, every turn loses the earlier turns' thinking and the increase repeats. Output quality and latency can be affected too. The developer should run evals on the assistant's own workload before relying on `"drop_block"`, and send the time as an update at the end instead.